**Q: To compare Claude effort levels, can I just switch from `high` to `low` halfway through one long session and watch the cost?**

Avoid that. Changing the top-level `effort` setting in the middle of a session invalidates the prompt cache, the feature that cuts the cost of repeated context. The invalidation distorts your comparison, so the cost difference you observe no longer reflects effort alone.

Give each effort level a separate session. For example, take a sample of your traffic, run it at `low` in one session and at `high` in another, and keep the level fixed from start to finish in each. Two or three levels tested this way give you a curve of accuracy against cost per task.